Moving a Java application from Amazon Bedrock's `bedrock-runtime` endpoint to `bedrock-mantle` changes the backend class that the Anthropic Java SDK client is given, and leaves the dependency as it was. The `InvokeModel` API on `bedrock-runtime` is served by `BedrockBackend`, whereas the other endpoint takes `BedrockMantleBackend`:

```java
AnthropicClient client = AnthropicOkHttpClient.builder()
    .backend(BedrockMantleBackend.fromEnv())
    .build();
```

Both classes ship in `com.anthropic:anthropic-java-bedrock`.